AWS STS issues the temporary credentials in the IAM assumed role path for Claude in Amazon Bedrock (`bedrock-mantle`). The developer first authenticates through the corporate identity provider and then assumes the IAM role. The credentials that come back from STS are used to sign requests. This is identity-federated access, and a session lasts 12 hours at most.